**Claude Agent SDK, Python: how do I get just the final answer out of the event stream? Do I have to search the list for it?**

No searching is needed. `ClaudeSDKClient.receive_response()` guarantees that the last event it yields is a `ResultMessage`, the event that closes out a run. Gather the events into a list and take the final element: its `.result` holds the answer, and its `.session_id` holds the session ID.

```python
from claude_agent_sdk import ClaudeSDKClient

async with ClaudeSDKClient(options=options) as client:
    await client.query("Lunch with Acme, $47")
    messages = [m async for m in client.receive_response()]

answer = messages[-1].result
session_id = messages[-1].session_id
```

In this example `options` is your `ClaudeAgentOptions` object. The events before the last one carry session metadata, text and tool-use blocks, and tool results.